A scanner that skips every key it doesn't recognize goes too far in one place. For Inference hooks, available only to Claude Enterprise organizations, skipping is correct for protocol fields: the protocol grows, and a properly written AI security server passes over new fields and block types without ever rejecting the request because of them. A tool's arguments are different, as they are not part of the protocol's own fields and must not be left out. Those arguments sit in `input`.